**Polling for output sync in Python?**

*How do I wait for outputs on a self-hosted Claude Managed Agents server with the Python SDK? I can't find a type for the sync event.*

The SDK has no type for `session.files_synced`, a preview event, so pass its name as a string. After the turn ends, fetch the newest event of two types until the sync event replaces the last tool result:

```python
client = Anthropic()
session_id = os.environ["SESSION_ID"]
betas = ["managed-agents-2026-04-01", "self-hosted-files-2026-12-09"]
event_types: list = ["user.tool_result", "session.files_synced"]

for _ in range(60):
    events = client.beta.sessions.events.list(
        session_id, types=event_types, order="desc", limit=1, betas=betas
    )
    if events.data and events.data[0].type == "session.files_synced":
        print("Files synced")
        break
    time.sleep(5)
```

Sixty checks, 5 seconds apart, give a 5-minute limit. Point the client at your server first.